An operations lead at a nonprofit checks agent sessions by hand and stops the ones that look expensive. She would rather have a hard ceiling on every run.

Create Deployment (`POST /v1/deployments`) in the Claude API's beta Managed Agents takes an optional `budget`, an enforced spend ceiling. It is copied onto each session at session-creation time. Without it, sessions are uncapped.

```json
{
  "budget": {
    "type": "limit",
    "max_list_cost": {"amount": "2500", "currency": "USD"}
  }
}
```

The amount is in cents, so "2500" is $25.00 per session. The deployment agent's model must have a public list price, or the request is rejected. If the agent has a multiagent roster, the whole roster is re-validated each time the deployment fires and copies the cap, and that check fails closed in the same way.